While wiring Claude to a private recipe-inventory service, a developer at a meal-kit company pasted a connection token and a private key into the same shared team note so that colleagues could redeploy quickly.

That shortcut is dangerous with MCP tunnels on Claude Platform, the research preview feature that reaches private Model Context Protocol (MCP) servers. In a tunnel, a proxy inside your network terminates the inner TLS layer, the encryption running from Anthropic's back end to that proxy. Someone who gets hold of the tunnel token **and** one of your TLS private keys could pose as your proxy and read MCP request payloads. The shared note hands over exactly that pair.

Handle the tunnel token and each TLS private key as high-value secrets, and take them out of the note. Securing both is your organization's responsibility, as is notifying Anthropic if you suspect a breach.